**Q: The custom model I added to Claude Code's `/model` list shows a raw ID and the text "Custom model (…)". Can I give it a friendlier label?**

Two variables control how the entry added by `ANTHROPIC_CUSTOM_MODEL_OPTION` is displayed, and you're seeing their defaults.

`ANTHROPIC_CUSTOM_MODEL_OPTION_NAME` sets the display name. Without it, the picker shows the model's name if Claude Code recognizes the ID, and the model ID itself otherwise. `ANTHROPIC_CUSTOM_MODEL_OPTION_DESCRIPTION` sets the description, which defaults to `Custom model (<model-id>)`.

```bash
export ANTHROPIC_CUSTOM_MODEL_OPTION="my-gateway-model"
export ANTHROPIC_CUSTOM_MODEL_OPTION_NAME="Team gateway model"
export ANTHROPIC_CUSTOM_MODEL_OPTION_DESCRIPTION="Routed through our gateway"
claude
```

Replace the placeholder `my-gateway-model` with your real model ID.